**Refusal reporting and its two gaps**

Refusal reporting in a Claude Managed Agents (beta) session with async tools depends entirely on idle events, which creates two gaps. The first is temporary: as long as a script works, the thread isn't idle, so nothing tells you about the refusal. The second removes the report altogether: when the agent reads a message before the thread idles, no event reports that refusal. An event history without a refusal therefore doesn't show that none occurred.